Recipe-planning agents at a meal-kit company call a supplier-ordering tool with tokens issued per agent. The operator preparing a rollback has removed the tool's hostname from the allowed list and considers the job done.

Half of it remains. The setup uses workload authorization grants, a beta feature of self-hosted Claude Managed Agents that involves two outside parties: the MCP server named in a `wag` credential, and the authorization server that issues the OAuth access token. During a rollback, both kinds of host stay out of the old release:

| Host to leave out | Where |
|---|---|
| Host of each `wag` credential | `mcp` lists and `CMA_MCP__ALLOWED_HOSTNAMES` |
| Host of each authorization server | `mcp` lists and `CMA_MCP__ALLOWED_HOSTNAMES` |

For a credential at `https://mcp.example.com/tickets`, the host is `mcp.example.com`. On a release with grants, the hosts return only after `agent_identity.wag` is set, credentials are replaced, and any post-restore steps are repeated.